Users of Ingrid Larsen's video-transcoding tool stare at a blank screen for minutes while a job runs on her Model Context Protocol (MCP) server. She wants to show progress and log lines, and is tempted to slip in updates about other users' jobs too.

MCP's Streamable HTTP transport supports the first idea. When the server answers a request with a Server-Sent Events (SSE) response stream (`Content-Type: text/event-stream`), it MAY send JSON-RPC notifications such as `notifications/progress` or `notifications/message` before the final response. The second idea is ruled out, because those notifications MUST relate to the client request that originated the stream.

Ingrid's server emits `notifications/progress` for the current job as it advances, then sends the final JSON-RPC response, which SHOULD terminate the stream.